Understanding classroom needs and holding the trust of millions of users are essential for introducing AI responsibly, according to Anthropic's case study of ClassDojo, which credits both to the company's grassroots growth. That growth came from a simple communication app for teachers, kids and families, adopted one teacher and classroom at a time without going top-down to school districts. The person who described this approach, and contrasted it with that of most education companies, was ClassDojo's Head of Product, Tom Pryor.